**The `comments` skill in the Regulatory Counsel plugin**

Anthropic's claude-for-legal repository on GitHub includes a plugin called regulatory-legal, also titled the Regulatory Counsel plugin. One of its skills, `comments`, handles the period during which a notice of proposed rulemaking (NPRM) is open for comment. The skill reviews open comment periods, logs decisions and tracks deadlines. A user invokes it as `/regulatory-legal:comments`, optionally adding `--decide CMT-ID` to record a decision on one tracked item.

The reasoning behind the skill separates two things. Whether to file a comment is an attorney's call. The risk the skill addresses is the deadline disappearing without any logged decision. It therefore surfaces the open periods and records what was decided.

Its default view is a "Comment Period Tracker" in three parts. The first lists items with a deadline in under 14 days, and the second lists open items with more than 14 days left. Both use the same columns: ID, regulation, deadline, days left, decision and owner. The third part shows recently decided items with the decision and its rationale. Two figures close the view: the total number open, and the number still undecided with a deadline under 30 days.

Three jobs fall outside the skill. It does not draft the comment letter, which is a separate attorney task. It does not make the filing decision; the attorney makes it and the skill tracks it. It also does not monitor post-comment activity. Once a decision is filed, the tracker's job is done, and the rulemaking is followed through `/regulatory-legal:reg-feed-watcher`.